# Questions and Answers: API Wrappers and Database Views in Claude for Manufacturing

**Where do these two options sit?**
The custom-connector skill in Anthropic's Claude for Manufacturing plugin (repository anthropics/claude-plugins-official) orders seven access paths. A vendor-native or hosted MCP (Model Context Protocol) server comes first and a community or third-party MCP second. A documented API with a scoped custom MCP wrapper is Tier 3, and a read-only database view or replica is Tier 4. Below them are a Zapier/iPaaS bridge, screen-level automation (RPA) and a scheduled export contract.

**How do Tiers 3 and 4 differ?**
Both have a medium build cost. The wrapper is real-time and maintained by whoever builds the connection. The view is near-real-time, with maintenance shared between the builder and the customer's database administrator (DBA).

**What can go wrong?**
For a wrapper, API access may be a paid license tier, rate limits apply, and the vendor may deprecate the API. For a view, a schema change breaks it silently, and it may void vendor support.

**Does the skill deploy the wrapper it generates?**
No. It produces the API assessment, the scoped surface design, the wrapper code, the field mapping and deployment instructions. Reviewing, deploying and hosting fall to an engineer.

**Does it create the database view?**
It does not. It hands over the view definition or SQL, the field mapping and an access request for the DBA, who creates the view and grants read access.

**Why stop there?**
A Claude skill makes artifacts and does not stand up or host infrastructure. The skill takes on the thinking, research and writing, and a person carries out the privileged action. The plugin presents this as its usual approval boundary and as the reason a connector skill is safe to ship.